Whether the previous fix held is the piece of information to be attached to every earlier case that a recurrence search turns up. Finding a prior nonconformance report (NCR) is not the end of the job, since Claude is also instructed to say if the corrective action taken then was effective. The instruction comes from `ncr-writeup`, a skill in Anthropic's Claude for Manufacturing plugin, which ranks this line as the most valuable one in the whole chain.